**Event order in a Claude Messages API stream**

A Claude Messages API stream delivers a response as a sequence of events. As a reference answer in the evaluation set of the Claude Cookbook's Retrieval Augmented Generation guide (published July 2, 2024) described it, the stream begins with a `message_start` event. Content blocks follow, and each block has its own start, delta and stop events. After the blocks come `message_delta` events, and a final `message_stop` event closes the stream. Separately from this order, `ping` events may be dispersed throughout.